**For our own column in a competitor matrix, can't I just have Claude Cowork read our public website?**

Internal sources are the better basis. Your website shows what marketing says about the product, while material such as your docs and Figma shows what the team has actually built and designed. In a competitive teardown, the matrix has a column for your own product next to those of the competitors, and that column should reflect the real product.

Say so in the prompt with a phrase like "our docs and Figma." Internal files such as a product overview doc can go in the working folder that Claude reads from, and you can add a connector for each tool you want Claude to use.